**Opening a link from a Zoom Virtual Agent integration**

To launch a URL from a Zoom Virtual Agent integration, a developer has three preferred options. Native code can intercept the URL in WebView delegates, JavaScript can call `window.open()`, or the page can use a DOM anchor link with `target="_blank"`. The `openURL` command JSON payload is left off the preferred list, having been marked deprecated in sample code comments from 2024. These recommendations come from the virtual-agent skill in the partner-built Zoom plugin, found in the anthropics/knowledge-work-plugins repository.